**Never attached any credential for my MCP server, so how can authentication have "failed"? Nothing was sent to reject.**

A missing credential is one of the three triggers. Claude Managed Agents (beta) reports `mcp_authentication_failed_error` when a Model Context Protocol (MCP) server required authentication and no matching credential was configured. In that case the connection was attempted unauthenticated, and the server required more.

The other two triggers involve a credential that exists. Either the server rejected the credential taken from the vault attached to the session, or refreshing an OAuth token failed. For your case, register a credential whose `mcp_server_url` refers to the server's declared `url`, and pass its vault's ID in `vault_ids` when creating the session.